Rosa directs a six-person food bank. Her donor history sits in one system, her foundation research in another, and her grant drafts in shared folders, so every funding application begins with an afternoon of copying between windows.

Claude for nonprofits, Anthropic's offering for mission-driven organizations, fits her situation. It connects Claude to donor management platforms, foundation research databases and collaboration tools, and it is available on the Team and Enterprise plans at nonprofit pricing.

Grant planning and donor communications are among its common uses. Rosa's team could also apply it to program design and evaluation, to data visualization and reporting, to research and landscape analysis, or to AI policy templates for the organization. Anthropic's use case library offers inspiration in each of these areas. For the Team plan, her first step is verifying the food bank's nonprofit status through Goodstack, Anthropic's verification partner.